The financial analysis plugin, the core of the financial services plugin set for Cowork, includes MCP (Model Context Protocol) connectors for third-party financial data providers. Providers covered include Daloopa, Morningstar, S&P Global, FactSet, Moody's, MT Newswires, Aiera, LSEG, PitchBook, Chronograph, and Egnyte. Access to these connectors may require a separate subscription or API key from the respective provider, and the provider is the party to contact for details.